Why does a deny on `aws-external-anthropic:Create*` fail to stop new memories from being added to a store on Claude Platform on AWS? AWS IAM classifies adding a memory as `UpdateMemoryStore`, not `CreateMemoryStore`. Editing or deleting an individual memory maps to that same update action, and so does redacting a version through `POST /v1/memory_stores/{id}/memory_versions/{id}/redact`. `DeleteMemoryStore` is not involved in any of these, which means denying `aws-external-anthropic:Delete*` permits both removal of single memories and redaction of versions to continue.